A magazine's editors spent a long email chain on the autumn issue. They agreed on the cover story, but two of them still disagree about the page count. Grace, the managing editor, worries that a tidy write-up will read as if everything were settled.

Claude Cowork can turn the chain into a decision log entry, a record of outcomes, owners and open questions, and Grace guards against false tidiness in the prompt. She asks Claude for what was actually decided and also for "what's still open or contested". Calling out "still open or contested" means the entry doesn't paper over disagreement, and the team knows exactly what still needs a call. The cover story belongs under the decision, and the page count belongs among the open questions for the editors to resolve.